**Q: Custom tools in `anthropic_beta_agents`: what fields do I get?**

Four, all read-only. The `anthropic_beta_agents` data source in the Anthropic Terraform provider lists agents under `items`, each with a `tools` list, and a custom tool is described at `items.tools.custom`. Its attributes are:

- `name`, a String
- `description`, a String
- `input_schema`, a String containing the JSON Schema for the custom tool's input parameters
- `permission_policy`, the permission policy for this tool, with the nested attributes `always_allow`, `always_ask` and `auto`

Unlike the `write` tool's configuration or an entry in an MCP toolset's `configs`, a custom tool has no `enabled` attribute. Its `permission_policy` can also be absent when none was set, which means `always_allow`.